**My custom tool event says "allow", so I marked it as done, but no result ever showed up. Didn't Anthropic run it?**

No, custom tools in Claude Managed Agents are run by your application. On an `agent.custom_tool_use` event, `evaluated_permission: "allow"` means that the call is yours to run, not that it already ran. The meaning differs from `agent.tool_use` and `agent.mcp_tool_use` events, where an `"allow"` outcome under `always_allow` or `auto` says the call ran. For a custom tool, the agent emits the `agent.custom_tool_use` event and your code reads its `evaluated_permission`. If the call is allowed, your code executes the tool and sends the output back in a `user.custom_tool_result` event.